After a request of his was rejected by the server, a backend developer named Olu proposes a patch to the Anthropic SDK for Java. It repeats the server's check locally before sending, and it also fills in a missing value and strips a field he thinks is unnecessary.

Under REVIEW.md in anthropics/anthropic-sdk-java, a reviewer would report both parts as Important. The first matches the item "A client-side copy of validation that the API does": the Claude API already performs that check, and the SDK is not meant to duplicate it. The second matches "Code that validates, reorders, defaults or drops part of a request the caller built". Filling in a value is defaulting and stripping a field is dropping; changing the order of parts of the request, or validating them, would be flagged in the same way.